Tomás works inside `apps/mobile`, one subfolder of a large repository. He keeps personal configuration there that opens a shared assets folder outside the project and picks a location for Claude's automatic memory. After updating, neither entry has any effect.

Claude Code 2.1.359 (January 5, 2027) placed two limits on a subfolder's own `.claude/settings.local.json`. First, the file stopped granting outside folders while `blockReadsOutsideWorkingDirectories` or `blockWritesOutsideWorkingDirectories` is on. With either setting on, Tomás adds the assets folder with the `/add-dir` command instead.

Second, `autoMemoryDirectory` in that subfolder file became ignored. To make the value count, he moves it into the repository root's file. The two limits differ in scope: the folder restriction depends on one of the blocking settings being on, whereas the `autoMemoryDirectory` change carried no such condition.